# Design note: keeping workspaces apart under Enterprise Managed Auth

**Context.** Our MCP connector will support Enterprise Managed Auth (auto-connect) for organizations on Claude Team and Enterprise plans. Claude sends our authorization server a signed JWT, the identity assertion, and we return an access token. A workspace is a customer's tenant in our product, `iss` names the assertion's issuer, and `aud_tenant` is the tenant ID.

**Issuer lookup.** We accept only an `iss` that a workspace currently has registered. The path is part of the comparison, so a URL that matches a registered issuer in everything except its path is refused. Once a workspace removes or replaces an issuer, assertions from the old one fail.

**Choosing the workspace.** When more than one workspace has registered an `iss`, we don't guess: without an `aud_tenant` that picks one, the assertion is refused. An `aud_tenant` also cannot reach a workspace that hasn't registered that `iss`.

**Matching the user.** A Claude-issued assertion is refused when two conditions hold together: our service hasn't verified the address, and the address is on a domain that the workspace hasn't verified.

**Registering issuers.** Express admin setup lets Claude send the issuer to our setup endpoint after an administrator approves. That endpoint turns down an issuer already registered to another customer's workspace. It also turns down anything other than a Claude issuer URL or the workspace's own single sign-on issuer.

**Listing consequence.** We accept Claude-issued assertions and use `aud_tenant`. When we declare support in the developer portal and select **Claude-issued**, we therefore set **Tenant ID field in Claude-issued setup** to either **Required** or **Optional**.